**Keeping follow-up turns on the model that accepted**

Once a refused Claude Fable 5 turn has been answered by Claude Opus 4.8, later turns can stay on Opus 4.8 without any routing code. The Anthropic SDK's refusal-fallback middleware remembers the accepting model and also handles the fallback content blocks in the history. In Python, the setup is a single `BetaRefusalFallbackMiddleware` on the client, and the memory is a `BetaFallbackState` object reused across turns.

```python
from anthropic import Anthropic, BetaFallbackState, BetaRefusalFallbackMiddleware

client = Anthropic(
    middleware=[BetaRefusalFallbackMiddleware([{"model": "claude-opus-4-8"}])],
)
state = BetaFallbackState()  # reuse across turns

def chat_turn(messages):
    with state:
        return client.beta.messages.create(
            model="claude-fable-5",
            max_tokens=1024,
            messages=messages,
        )
```